**Q: Go SDK. Which field tells me whether a Claude model can summarize a conversation on request?**

Read `Capabilities.Compaction`. The feature is called on-demand compaction, a beta in which you send `compaction: {"type": "summarize"}` and Claude answers with a summary block in place of a reply. It works only on models that support it, so a check before the request is worthwhile.

Call the Models API with the `compact-2026-09-04` beta header attached, then look at the compaction capability on the model you plan to use. C# shares the Go spelling, `Capabilities.Compaction`; outside those two SDKs the field is `capabilities.compaction`. The same beta header belongs on the compaction request and on each later request that carries the signed block.